**Does the Claude on Google Cloud security webinar only cover permissions per agent? I assumed user-level rules weren't part of it.**

User-level rules are part of it. The Anthropic and Google Cloud webinar "Claude on Google Cloud: Monitoring and Securing Agents at Scale" teaches how to enforce both per-agent and per-user policies, along with how to give each agent a scoped identity of its own. The tools it names for this work are Agent Identity, Cloud IAM, and Agent Gateway. This topic speaks to one of the two questions that the session raises for security and IT teams, namely how to enforce what an autonomous agent is allowed to do.